**New Look** is a setting of the Claude Code VS Code extension that affects which buttons and commands you see. Some need the setting, and others change with it. For that reason it is one of two things to check when a button or command can't be found. The other is the installed version: features and commands have minimum versions, so update the extension in VS Code's Extensions view as well.